A site reliability engineer notices that her approval rules cover `low`, `medium`, and `high` risk ratings. She wants a condition for the remaining case too, where the rating run ends without picking any of them.

In Claude Approvals, in public beta for Team and Enterprise organizations, the rating comes from a classifier, which answers a question about a pull request. A condition can also read how a run ended with no answer, by comparing the classifier's name with `error` or `incomplete`:

```yaml
if: "repo/change_risk = error"
```

The `= incomplete` form is written the same way. She doesn't declare these words in the classifier's `def.yml`, because `error` and `incomplete` can't be used as output values. She also keeps the strict verdict on the rule itself, since the rule's verdict applies when a run gives no answer.